Recurring reporting prep fell from days to hours for one growth marketer featured in Anthropic's Claude Tag guide for startups. By her account, the old routine meant complicated SQL and a manual refresh of the numbers each week or month. Several data-team dashboards have since given way to Claude artifacts of her own, which she does not refresh by hand. She is Daisy Zhang, who heads growth marketing at Descript, where teams bring data questions to Claude Tag in Slack.